Two developers open the same repository in Claude Code and get different behavior. Amara, the team lead, suspects a personal override somewhere, and she wants a mod that shows each layer of configuration side by side.

`$.settings.read` in the mods API, which hooks receive as `$`, accepts a `source` argument that names one settings source:

* `user`: `~/.claude/settings.json`
* `project`: `.claude/settings.json`
* `local`: `.claude/settings.local.json`
* `flag`: what is passed with `--settings`, and the SDK's inline settings
* `policy`: managed settings

Each call reads one source, so her JavaScript makes one call per layer:

```javascript
const project = await $.settings.read({ source: 'project' })
const local = await $.settings.read({ source: 'local' })
```

Both developers run the mod and compare results. A source with no settings comes back as `{}`, which rules that layer out.